# Troubleshooting: a Claude refund request that can't move forward

### You can't log in to the account that was charged

*Cause:* The usual refund request for a paid Claude plan begins with logging in, which fails if, for example, you have lost access to the email account you signed up with.

*Fix:* Contact Claude's Support team from a different email address, and cc the email address tied to the account you can't access. Then write back to cancel your paid plan and request the refund so that the team can assist.

### You disputed the payment with your bank

*Cause:* Disputed funds are pulled back immediately, so Claude's Support team cannot process a refund while the dispute is pending.

*Fix:* Choose one of two routes. You can keep working with your bank until the dispute is resolved, or you can withdraw the bank dispute, which allows Anthropic to process a refund.

### You bought the plan on Claude for Android

*Cause:* What Support needs from you depends on the state of the subscription.

*Fix for an active subscription:* Support has to check your eligibility before assisting with a refund. Provide any relevant details upfront when you get in touch.

*Fix for an inactive subscription:* Send Support either the email address associated with your Google Play account or your GPA order number, so that the team can review the charge and your eligibility. Your Google Play receipt shows the order number in the form GPA.xxxx-xxxx-xxxx-xxxxx.